Odalys runs a small translation agency and uses Claude with several helper agents. She keeps wondering whether she is paying for a heavier model than a given job needs, and whether a lighter setting would hurt the harder passages. Choosing by hand for every task and every helper eats up her afternoons.

The Claude marketplace lists a plugin called ModelMancer that is aimed at this question. According to its listing, it picks the right Claude model and effort for every task and helper agent, aiming for the best quality at the lowest cost. The listing also says that it learns from the user's outcomes. These are the listing's own claims about the plugin. To try it, Odalys opens the ModelMancer page at claude.com/marketplace/plugins/modelmancer and uses the "Add to Claude" link.